**Placing `cache_control` when `tool_choice` varies**

A `cache_control` breakpoint marks a prompt caching position in a Claude API request. If `tool_choice` changes between requests, put the breakpoint before the variation point, or else keep `tool_choice` stable. A varying `tool_choice` is one likely cause of every request being a cache miss. The others are a changing thinking configuration and a changing `output_config.effort`, and both should stay constant for the life of a cached conversation.